The `managed-agents/self-hosted-sandboxes` directory of Anthropic's claude-quickstarts GitHub repository collects demos of running Claude Managed Agents sessions on infrastructure the developer controls. Four of them are poller demos, in which a host process polls a work queue for sessions: `docker`, `docker-memory`, `archil` and `openshell`. Five more are started by a webhook instead of a poller, each on a different provider's compute: `cloudflare-containers`, `cloudflare-worker`, `daytona`, `modal` and `vercel`.